**How to set a weekday reminder for AI Fluency for Scientists**

The Claude Academy course AI Fluency for Scientists (beta) has 40 lessons, and the hard part of finishing them is remembering to come back. Its first lesson, "Set a daily reminder," takes 2 minutes and deals with that problem. One of the ways it offers is a scheduled task in Claude, which is a request that Claude runs at a recurring time and that here sends a nudge each weekday.

1. Pick a time that you can keep. Look for 10 minutes that are usually quiet, such as your first coffee or an incubation.
2. Open claude.ai and start a new chat.
3. Paste in the prompt below, replacing the bracketed text with your chosen time.

```
Set up a scheduled task that runs every weekday at [a time of day] for the next eight weeks.

Each time, remind me to do the next module of my course, AI Fluency for Scientists. Give me one short line of encouragement and this link: academy.claude.com/courses/ai-fluency-for-scientists

Send it by email if you can. If you can't, tell me where I will see it.
```

4. Check that the reminder exists. Find the first one in your calendar, or under Scheduled in Claude's sidebar.

The prompt has three parts: the schedule, the content of each reminder, and the delivery. Its last line asks for email without assuming that email is possible, and asks Claude to name the place where the reminder will appear if it is not.

Missing a day does not mean starting over. Pick up where you left off.